Oluwaseun owns his company's Claude Team organization. Developers want Claude to operate apps on their Macs, and he asks what protections he must configure first.

Computer use in the Claude Code CLI is in public beta for Team and Enterprise, where it needs v2.1.336 or later and an Owner to turn it on; Pro, Max and Ultra plans have it too. Five built-in guardrails need no configuration:

- **Per-app approval**: Claude controls only apps approved in the current session.
- **Sentinel warnings**: apps granting shell, filesystem or system settings access are flagged before approval.
- **Terminal excluded from screenshots**: Claude never sees the terminal window.
- **Escape**: `Esc` in the terminal stops Claude.
- **Lock file**: one session at a time controls the machine.

These reduce risk. Computer use still runs on the actual desktop, unlike the sandboxed Bash tool.